Long refactoring jobs keep crashing Marcus's build script with an unhandled error that includes `Reached maximum number of turns`. This is how a single-shot `query()` in the Claude Agent SDK ends after a failure: it first yields an error result message and then throws in TypeScript, or raises in Python. Hitting the `maxTurns` limit is one such case, and its result message has the `error_max_turns` subtype. To exit cleanly, Marcus wraps the whole message loop in `try`/`catch`. The Python equivalent is `try`/`except` around `async for`.

```typescript
import { query } from "@anthropic-ai/claude-agent-sdk";

try {
  for await (const message of query({
    prompt: "Refactor the billing module",
    options: { maxTurns: 20, permissionMode: "acceptEdits" },
  })) {
    console.log(message.type);
  }
} catch (error) {
  console.log(`Session ended with an error: ${error}`);
}
```

Checking the result's `subtype` inside the loop tells him that the turn limit ended the run.